Being able to use a model does not guarantee that every Claude API request to it goes through. A call may still be blocked because a requirement attached to access is unmet; a restriction on region is one example, and identity verification is another. The response includes a message explaining the step to take, so it is worth logging or displaying in full. The status for this kind of block is 403, error type `permission_error`.